**`claude_desktop_config.json` values in SSH sessions**

`claude_desktop_config.json` is a file from which Claude Desktop sends MCP server values to the remote machine for SSH sessions, which run Claude Code on that machine. For each MCP server, Desktop sends the server's arguments and those of its environment variables whose names start with `MCP_`. The values arrive unchanged. Unless you trust the remote machine with a secret, keep that secret out of the arguments and out of those variables.